A software vendor sells an equipment-manual chatbot to manufacturers, and its customers buy Claude through different clouds. The architect wants to store each manual once and point to it in later requests, but first needs to know whether that design holds wherever the product is deployed.

The Claude Files API, which stores an uploaded file and returns a `file_id` for later requests, has stable status on these four platforms:

* Claude API
* Claude Platform on AWS
* Claude Models on Google Cloud (Anthropic managed)
* Microsoft Foundry (hosted on Anthropic)

The qualifiers in the names are part of the condition: the Google Cloud entry is the Anthropic managed offering, and the Microsoft Foundry entry is the one hosted on Anthropic. For a customer on any of the four, the chatbot can upload a manual and refer to it by `file_id` in Messages requests.